A quality manager opens an inspection summary at seven and assumes the figures are from this morning. How old they really are is the first thing she needs to know. In the Claude for Manufacturing plugin from Anthropic, the shared "absent is not zero" guidance sets the standard: "Freshness is a headline, never a footnote." Every skill that reads an export, meaning a file a plant system writes out on a schedule, is told to state up front each source's timestamp and the window of time it covers. The reason given is that a weeks-old, unnoticed export is the normal failure, not the exotic one. There is a related instruction for systems that could have been read live. When one of them is read from a file instead, the skill names that data as export-sourced, so nobody assumes they are looking at this morning.